Calling the Claude Code Analytics API costs nothing. Requests to `/v1/organizations/usage_report/claude_code` are free, although they do require Admin API credentials. The `estimated_cost.amount` values inside a response are a separate matter: they give the estimated cost, in cents USD, of each Claude model used in Claude Code, not a price for the analytics request.